Sending the key `Region` reaches a project tag stored as `region`, yet sending the value `EMEA` doesn't match a value of `emea`. The Usage and Cost Analytics API (beta header `analytics-usage-cost-2026-08-24`) ignores case in keys and respects it in values. A parser that looks for `Region` in the returned rows would miss the tag, because rows carry the stored spelling. To learn the stored spellings, list the tag keys with an Enterprise Admin API key whose scopes include `read:project_tags`.